A senior counsel reviewing a draft grumbles that it marks more holes in the evidence than he believes exist. He asks why the tool does not simply raise fewer warnings.

The lean is deliberate. The `/claim-chart` skill in Anthropic's litigation-legal plugin (repository anthropics/claude-for-legal) biases its default toward over-flagging gaps, and it explains the choice by comparing two kinds of error.

The skill calls under-flagging a one-way door. Its examples are a complaint filed without plausibility on an element, an MSJ (motion for summary judgment) response served without evidence for a disputed element, and a case tried without proof of damages.

Over-flagging it calls a two-way door, because the attorney clears flags in review. The counsel's next step is to go through the gap list, check each flag against the record, and clear the ones for which evidence exists.